Every Friday, a marketing analyst named Dele messages the Owner of his company's Claude Team organization to ask how many people used the campaign-brief plugin that he built. He assumes that the real numbers are visible only to administrators.

Dele can look them up himself. Members on Claude Team and Enterprise plans see usage figures on a plugin's or skill's own page. When the Owner opens an item from the **Inventory** tab in **Organization settings**, its page shows **Users (30d)**, the number of distinct people who used it in the last 30 days, and **Activity (30d)**, the number of times it was used in that period. These are the same figures that Dele sees when he opens the plugin himself. What the **Inventory** tab adds for the Owner is one view across all of the organization's plugins and skills.